After an owner resets a user's rate limits, moves a user to another seat tier, or updates a spend limit in Claude for Government, the user's very next request already reflects it. These are examples of how most changes behave in the organization admin portal, where they take effect right away. The timing for Config page settings reaching Claude applications is treated separately.